A few hours of guided practice was enough for most small business owners to get past using AI as a chatbot and start running multi-step tasks, Anthropic's Lina Ochman reported on September 10, 2026. The turning point she described was the first workflow: after building one at the keyboard, with help close by, owners felt able to continue building and to put production agents into use. She credited this hands-on time with closing the AI fluency gap seen on the Claude SMB Tour.